**Keeping your own copy of a Claude artifact**

Holding on to an artifact independently means opening it in Claude and exporting or downloading it, where that is offered. The reason is that the data export supplies only a pointer, which has two dependencies: the artifact must still be available, and the person clicking must be signed in with an active Claude account that has access to it. If either condition fails, the exported artifact link does not open.